A solo developer runs a few small tool servers and scripts for her AI agent on a laptop. She wants to fence each one into certain folders and certain hosts, but setting up and maintaining containers for them feels like too much work. On October 8, 2025, Anthropic introduced a sandbox runtime aimed at this, released as an open source research preview. It lets a developer define exactly which directories and network hosts an agent can access, without the overhead of spinning up and managing a container. The runtime is general: Anthropic says it can sandbox arbitrary processes, agents and MCP servers. Claude Code itself uses the same runtime to sandbox its bash tool, the tool through which Claude runs commands.